**Our long system prompt gets resent on every call to Claude Fable 5.2 through Amazon Bedrock. How should I cache it there?**

Mark explicit cache breakpoints in the request. Prompt caching, in both its 5-minute and 1-hour forms, is GA on Amazon Bedrock, but the way you turn it on matters for this model.

Bedrock serves Claude Fable 5.2, and also Claude Mythos 5.2, only on the `bedrock-runtime` endpoint. Automatic prompt caching, which you enable by putting `cache_control` at the top level of the request, is rejected by that endpoint with a 400 error. The rule belongs to the endpoint, so any Claude request sent to `bedrock-runtime` needs explicit breakpoints rather than the top-level field.